Because Claude Desktop appends `/v1/messages` to an LLM gateway's address, the address an administrator enters should not end in `/v1`; `https://llm-gateway.example.corp` has the right form. It belongs in the **Gateway base URL** field. For users to sign in with work accounts, **Credential kind** must be **Interactive sign-in** and **Inference provider** must be **Gateway**. These single sign-on settings are in the **Connection** section of the window opened by **Developer > Configure Third-Party Inference…**.